Giving Claude a Stripe credential in Claude Tag is one step, and making sure Claude knows how to call Stripe's API is another. For the second step, an admin opens the Claude Tag admin settings, goes to the **Skills and plugins** tab, and adds the Stripe plugin, which comes from Anthropic's plugin marketplace. That plugin is meant to be used together with the Stripe connector.